**MCP parameter deny rules in Claude Code**

A rule of the form `mcp__<server>__<tool>(param:value)` is a Claude Code permission rule for one tool from an MCP (Model Context Protocol) server. Placed in the `permissions.deny` list of a settings file, it blocks calls to that tool when the named parameter has the given value. The name before the parentheses identifies the server and the tool, and the parentheses hold the parameter and the value to match. Parameter rules for MCP tools in settings files need Claude Code v2.1.352 or later.

```
mcp__<server>__<tool>(param:value)
```